Once a worktree's commits were on the local copy of the `origin` remote's default branch, and the main checkout was on that same branch, the background session using the worktree could be deleted as of Claude Code v2.1.248. Both conditions had to hold. In earlier versions, deleting such a session, one of the terminal-free conversations managed in the research-preview agent view, was refused with the message `has commits that are not pushed anywhere`.